**REVIEW.md**

REVIEW.md is the pull request review policy in Anthropic's AI-native SDLC playbook. The tech lead writes it and places it at the repo root. It is divided into the passes the organization cares about: bugs and logical errors; security and vulnerabilities; and compliance against spec.md (the spec), plan.md (the implementation plan) and design principles. The file also defines what counts as an Important finding as opposed to a Nit, and it states what the review should skip.